Even a single trial call has to wait if your customer uses a key with Enterprise Frontier Safeguards (EFS) and that key isn't attached yet. Attach the key first, and only then send requests, whether for testing or for real traffic. The rule covers the Claude Platform workspace that is tied to that one customer's user profile, which is called a linked workspace.